Someone already listed as a smart reports delegate in Claude Enterprise may later be moved to a different access level, even though delegates need to be on Custom roles. Switching the level back in Organization settings > Members corrects the problem. On the Manage access screen, this situation is flagged with a badge on the person's row reading "Not on Custom roles".